**I'm new to this plugin. If a portfolio lagged its benchmark, do the sample talking points in Claude for Financial Advisors really have the advisor say so up front?**

Yes. In the fictional Miller sample of `/pre-meeting` output, the Talking Points & Anticipated Questions section notes that the quarter trailed the blended benchmark by 0.3 points, driven by the international underweight, and tells the advisor to "say so first, and plainly." It then cites the financial plan as the planning platform last ran it, in May: an 81% probability of success, with retirement starting in 2030.

Likely client questions follow, each prefixed "Expect:" and paired with a prepared response. For "Why are we behind the benchmark?", the response is that the equity sleeve holds about 80/20 domestic to international against the model's 70/30. All figures are illustrative.